Claude Mythos 5.2 lists two cutoffs, and both are June 2026: the training data cutoff and the reliable knowledge cutoff. The second term means the date through which a model's knowledge is most extensive and reliable. Claude Fable 5.2 and Claude Haiku 5.5 also have a reliable knowledge cutoff of June 2026. Claude Opus 5.6 and Claude Sonnet 5.6 extend four months further, to October 2026.